`inferenceAnthropicAwsApiKey` is the configuration key behind the **AWS API key** field in Claude Desktop on 3P. It is needed only for the API key method of connecting to Claude Platform on AWS, and its value is a key generated in the AWS Console under **Claude Platform on AWS > API keys**. Keys from the Claude Console don't work with this provider. An exported configuration file contains the key in plain text, so deploying that file places it on every device.